**Worked example: preparing a Google Ads campaign with Adspirer**

Suppose a marketer has installed the Adspirer Ads Agent plugin from the Claude marketplace and wants to work on Google Ads. On that platform the plugin covers search campaigns, Performance Max (a Google Ads campaign type), asset management and ad extensions.

For a local service business, the marketer can begin with keyword research:

```
/keyword-research emergency plumbing business in Chicago
```

The plugin answers with keyword suggestions, along with search volume, ranges for cost per click (CPC) and budget guidance.

Creating a campaign is done by asking in ordinary language. For a different client that sells watches, the marketer could use one of the example prompts from Adspirer's listing:

```
Create a Google Performance Max campaign for luxury watches targeting New York with a $50/day budget
```

One sentence carries four pieces of information. The campaign type is Google Performance Max, the product is luxury watches, the target location is New York, and the daily budget is $50.

Campaign creation is guided by the plugin's built-in best practices skill. That skill brings workflows specific to each platform, budget minimums and safety confirmations. Adspirer's listing says this ensures that the user always confirms before real money is spent, so by that account the marketer would confirm before the $50 daily budget is put to use.